**Q: Three quick ones on tool limits for Claude's Microsoft 365 connector: can members tighten them, how do I unblock a tool, and how do I reset?**

On Team and Enterprise plans, where you set a limit per tool for the whole organization:

- **Tightening:** Members can pick a stricter setting for themselves than the one you chose.
- **Unblocking:** To turn on a tool that is **Blocked**, select **Always ask** or **Always allow** in its row.
- **Resetting:** To undo your choice, select the **X** in the tool's row, which is named **Use connector default**.

The controls are in the connector's **See details** view under **Organization settings > Connectors**.